**Everything is provisioned: an agent that declares an MCP server, an environment, and a vault holding the server's credentials. What does the Java call look like that ties these together in Claude Managed Agents?**

Session creation is where they meet. Give `SessionCreateParams.builder()` the agent's ID and version, the environment ID and the vault ID:

```java
var session = client.beta().sessions().create(SessionCreateParams.builder()
    .agent(BetaManagedAgentsAgentParams.builder()
        .id(agent.id())
        .version(agent.version())
        .build())
    .environmentId(environment.id())
    .asyncTools(BetaManagedAgentsSessionAsyncToolsEnabledParams.builder().build())
    .addVaultId(vault.id())
    .build());
```

The line that matters for authentication is `addVaultId`. The agent's MCP declaration holds just a name and a URL, so the session supplies the vault that contains credentials for that URL.